**Our self-hosted Claude Managed Agents server runs an egress gateway. How do the tools inside a custom sandbox image learn to use it?**

Through a wrapper script named `cma-with-egress`. It points the session's tools at the egress gateway, if your server runs one. The script ships in the release archive as `image-build/with-egress.sh`. When you build your own image, copy it to `/usr/local/bin/cma-with-egress` and make it executable.

It has to run before the worker starts, so it leads the start command, followed by the script that clones the session's repositories:

```bash
cma-with-egress cma-with-repositories ant beta:worker run ...
```

If your image runs the archive's `kubernetes/sandbox/worker.sh`, don't add that prefix yourself; the script already starts the worker this way.